Hannah maintains a client that issues refunds when an agent asks for one. A request came in with no permission decision attached, and her handler treated the missing value as approval.

That default is wrong for Managed Agents sessions on Amazon Bedrock (beta). A refund function run by her client is a custom tool, and its calls appear as `agent.custom_tool_use` events. If `evaluated_permission` is absent, no decision is shown and the server may have refused the call. The client runs the tool only once a `session.status_idle` event lists the call's id in `stop_reason.event_ids`. This holds even if the listing takes a long time or never happens.

Hannah's handler should therefore keep such a call pending and compare its id with the `stop_reason.event_ids` of each idle event. A call that does carry `evaluated_permission` is handled on arrival instead.